**Tool hook execution timeout**

The tool hook execution timeout in Claude Code limits how long a tool hook may run. Claude Code 2.1.3, released on January 9, 2026, changed this timeout from 60 seconds to 10 minutes. A tool hook that needed more than a minute, and so would have exceeded the earlier limit, had up to 10 minutes after that release.